Residents ask a city services chatbot about trash pickup and parking permits. Its reference list looks broken: one entry reads "page_final_v3", another links to an address that expired with someone's session, and a third shows only a bare file path.

Those values come from the application. Each citation that Claude produces from a `search_result` block on the Messages API carries the `source` and `title` the developer supplied. The fix is in how the blocks are built:

```json
{
  "type": "search_result",
  "source": "https://city.example.com/services/parking-permits",
  "title": "Residential Parking Permit Rules",
  "content": [{ "type": "text", "text": "Permits are renewed each January." }],
  "citations": { "enabled": true }
}
```

A well-structured block uses a clear, permanent URL as its `source`, written in the same format everywhere in the application. Its `title` is descriptive and accurately reflects the content. Formatting should also stay consistent from one result to the next.